**Rehearsing a marketplace synchronization without side effects**

You can learn whether a Git marketplace would synchronize cleanly while leaving no trace in your Claude Enterprise organization. Such a rehearsal connects nothing, stores nothing, and writes no record to the Activity Feed. Where the content lives decides which Plugins API call to make. Content in a public GitHub repository goes to `POST /v1/organizations/plugin_marketplaces/validate_repository`. Content that you have zipped from the marketplace directory goes to `POST /v1/organizations/plugin_marketplaces/validate_archive`. Actually connecting the repository remains a separate step, done in claude.ai.